# Three Prices for One Cached Prefix on the Claude API

Prompt caching on the Claude API has three rates of its own, each quoted in USD per million tokens (MTok). "5m cache writes" is what it costs to write a prompt prefix to the 5-minute prompt cache. "1h cache writes" is the same operation against the 1-hour prompt cache. "Cache hits and refreshes" is the charge for reading a prefix back, and the read refreshes that prefix as well.

Writes carry a premium over base input. Across Anthropic's listed rates, a 5-minute write comes to 1.25x the base input price and a 1-hour write to 2x. Claude Opus 5.6 shows the pattern: $4 base input, $5 for the shorter write, $8 for the longer one.

| Models | 5m write | 1h write |
| :-- | :-- | :-- |
| Claude Fable 5.2, Mythos 5.2 | $10 | $16 |
| Claude Fable 5.1, Mythos 5.1, Fable 5, Mythos 5 | $12.50 | $20 |
| Claude Opus 5.6, 5.5 | $5 | $8 |
| Claude Opus 5, 4.8, 4.7, 4.6, 4.5 | $6.25 | $10 |
| Claude Opus 4.1, Opus 4 (retired) | $18.75 | $30 |
| Claude Sonnet 5.6, 5.5, 5 | $2.50 | $4 |
| Claude Sonnet 4.6; Sonnet 4.5 and 4 (retired) | $3.75 | $6 |

Reads are discounted, and the discount depends on the model. The standard multiplier is 0.1x base input. Claude Opus 5.6, Opus 5.5, Sonnet 5.6 and Sonnet 5.5 read at 0.05x. Claude Fable 5.2, Mythos 5.2, Fable 5.1 and Mythos 5.1 read at 0.025x, but Claude Fable 5 and Mythos 5 keep the standard 0.1x. A write rate can therefore be derived from base input alone, while a read rate has to be looked up for the specific model.